**Which label leaves room for the finished map?**

Stitching drone photos into a site map takes a construction-survey app several minutes. Once the upload step succeeds, the developer is tempted to mark the tool call as done and send the map afterward.

On the Claude API, that would close the call too early. With async tools, on a model that supports them, a `tool_result` block's `status` takes one of three values, and just one leaves the call open. `running` means the call is still going and accepts more results. `completed` means it has ended, and `failed` means it has ended with an error. After the upload, the custom tool's call should therefore get:

```json
{
  "type": "tool_result",
  "tool_use_id": "toolu_01",
  "content": "Photos uploaded. Stitching is still running.",
  "status": "running"
}
```

The request also needs the wait tool in `tools`. The map goes in the final result, and the app drops any output that arrives after it.